**The `wag` credential type**

`wag` is a vault credential type in self-hosted Claude Managed Agents. Adding a credential of this type to a vault is how an agent uses a workload authorization grant, the beta mechanism that gets an OAuth access token for the agent. Its `scope` holds a space-separated list. When no scope is given, the rules of the authorization server set the access. Keycloak is the exception to leaving it out: with that open-source server, always set the scope.

```json
{"type": "wag", "mcp_server_url": "https://mcp.example.com/tickets", "scope": "tickets:read"}
```